The Trust Portal is where Anthropic makes its security documentation available, including SOC 2 Type II reports and ISO 27001 and ISO 42001 certificates. Accessibility documents are obtained another way: Accessibility Conformance Reports, also called VPATs, cover the Claude web and mobile apps, and Anthropic provides them on request.